Which kinds of tool can a price-comparison agent pick up after a chat has begun? Its developer wants a custom coupon checker, an Anthropic-defined server tool and, for stubborn storefronts, control of a browser.

With the Messages API beta header `inline-tools-2026-09-15`, a `tool_addition` block in a system message can hold a `tool_definition`. Its `definition` is written exactly like an entry of the `tools` array. Custom tools, Anthropic-defined client tools and Anthropic-defined server tools all qualify, with their usual configuration, including `cache_control` and `defer_loading`. The coupon checker and the server tool can therefore arrive by value.

Browser control takes a different route. During the beta, defining the browser use or computer use tool in a message returns a 400 error that says so. The developer declares such a tool in `tools` and adds it later with a `tool_addition` block that references it.